**Q: We're moving from the direct Claude API to Claude Platform on AWS. Do the retention rules change, and how do we get a no-retention setup?**

The rules stay the same: Claude Platform on AWS uses the data retention policy of the first-party Claude API.

What you're describing is Zero Data Retention (ZDR), which is available on request. To have it enabled for your organization, contact your Anthropic account representative. When you do, ask about model coverage too, because a ZDR arrangement might not apply to every model. Covered Models, such as Claude Opus 5.6, require 30-day retention unless your organization qualifies to use them under ZDR.